Anthropic Human Review can be switched off for Enterprise Frontier Safeguards (beta) only when two requirements hold. First, Anthropic must have approved your organization. An Organization Admin accepts the terms to get that approval, and if no terms are offered, you ask your Anthropic account team. Second, your organization's policy must not require Anthropic Human Review. When it does, ask an admin to change it. While such a policy is in force, the **Enterprise Frontier Safeguards** card in the Claude Console might read **Ineligible**.